A bioinformatician is assembling reference datasets for an AI system that her company has determined is "high-risk" under European law. A colleague suggests one risk review at launch and using whatever data is on hand. She doubts that is enough. Anthropic's Enterprise AI Transformation Guide for Life Sciences, describing the EU AI Act's requirements for high-risk systems, supports her doubt on both counts. Risk management systems need documented assessments and mitigations across the system lifecycle, so a single review at launch falls short. Data governance must keep training and reference data relevant, representative and free from bias. In practice, she checks her datasets against those three qualities, while the team records each risk assessment and its mitigation throughout the system's life. According to the guide, the classification covers certain life sciences AI systems of organizations operating in Europe or serving European patients.